Keeping a dashboard's KPI cards, charts and table in agreement after a filter change is handled by one method in Anthropic's build-dashboard skill (data plugin, anthropics/knowledge-work-plugins). Starting again from `this.rawData`, it keeps only rows that pass all active filters and stores them in `this.filteredData`. The template's four filters are region, category, start date and end date. Three calls then refresh everything on the page:

```javascript
this.renderKPIs();
this.updateCharts();
this.renderTable();
```

The method that reads the filters and makes these calls is `applyFilters()`.